Grace maintains search over a software company's internal postmortem reports. A colleague looks for the engineering discussion tied to an incident from the cybersecurity analysis. The index holds each passage's own words but nothing about how passages connect, so it has no record of that link.

Contextual retrieval, taught in Claude Academy's "Claude with Amazon Bedrock" course, supplies the missing information. Before storing each chunk (a piece of the split report), Grace sends it to Claude with the full report and asks for a succinct snippet that situates it. The snippet might note that an incident named in the chunk is also mentioned in the Cybersecurity Analysis section. She stores snippet and chunk together in her vector and BM25 indexes. The retrieval system can then better understand what each chunk contains, how it fits into the larger document structure, and how it relates to other sections.